**What to tell users after a download timeout**

*Quick wording check: when `app.downloadFile` times out in my MCP App, I show "Nothing was saved, please retry." Fine?*

Change that message, because it can be false. A timeout means only that the MCP Apps SDK stopped waiting for a result, after 60 seconds by default. Claude's **Download file** dialog can remain open with a working **Download** button, so the user can still click it and save the file after your promise has rejected with `Request timed out`. Don't tell the user that nothing was saved. A message such as "The download couldn't be confirmed." describes what your app knows. To wait longer for the result, pass `{ timeout: 600_000 }` or another value in milliseconds as the second argument.